A 400 response after adjusting effort on a single message of a Claude API conversation can mean that the model, or the `thinking` setting the code sends, does not accept per-message effort. Where both accept it, that per-message change preserves the prompt cache, unlike a change to top-level `effort`. Separately, code that starts writing out the model's default `effort` value after leaving it unset causes no cache break, since the two forms are treated alike.